The time to review Google Drive files marked for deletion is before the removal request, since a separate question for every file is not guaranteed afterward. Read the flagged list, then ask only for the duplicates to be moved to the trash, and keep the job of emptying the trash for yourself. These precautions apply when cleaning up duplicates with the Claude in Chrome browser extension.